A name start such as `agents/` suits `aws_secrets_manager` and `hashicorp_vault`, which both require a trailing `/`. For `azure_key_vault` it must end in `-`, as in `agents-`, and `gcp_secret_manager` takes either `agents-` or `agents_`. A self-hosted Claude Managed Agents server puts this string at the front of the name of every secret it creates. The setting is `secret_store.prefix` (`CMA_SECRET_STORE__PREFIX`), and choosing a manager with `secret_store.type` makes it mandatory.